**Elicitation in Claude Code on the web and Claude Code projects**

Claude Code on the web (claude.ai/code) shows elicitation requests, the forms and links a remote Model Context Protocol (MCP) server sends on specification version 2026-07-28, to the person who owns the cloud session and has it open. Threads in Claude Code projects, on the web and in the Claude desktop app, show them to the project owner with the thread open, if the thread runs on infrastructure that Anthropic manages. The form and time limits for Claude Code on the web apply to those threads too.